Three background builds were running, and Kwame's MCP client asked the server for live updates on all of them. Updates came for only two. His dashboard showed the third build as frozen, and he had no idea why.

The answer is in the server's acknowledgement. In the MCP Tasks Extension (SEP-2663, created 2026-04-27, Final), each build is a task, and the client requests updates with `subscriptions/listen`. The server responds with a `notifications/subscriptions/acknowledged` notification whose `params.notifications.taskIds` lists the task IDs it has agreed to send status notifications for, if any:

```typescript
export interface SubscriptionsAcknowledgedNotification extends Notification {
  method: "notifications/subscriptions/acknowledged";
  params: {
    notifications: {
      taskIds?: string[];
      // Other existing fields...
    };
  };
}
```

Kwame compares this list with the IDs he requested and polls `tasks/get` for any task that is missing from it. The SEP preserves the design as accepted, while the current MCP specification is authoritative.